Passengers at a ferry terminal ask a timetable assistant questions from a touchscreen. First attempts never return a 400 error, yet the automatic second attempt after a Claude refusal does. The developer is puzzled, because the same request body was valid a moment earlier.

That sameness is the cause. Client-side fallback, a beta SDK middleware that retries refused requests on the models a developer lists, sends the original request's settings along with the retry. A setting accepted by the first model might not be accepted by the fallback model. `speed: "fast"` is a common culprit, so check whether the assistant sends it.

Read the field name in the 400 error. Then, on that model's fallback entry (its item in the list), set the field to another value, or to `null` to remove it. Anthropic's guidance on fallback with fast mode covers the `speed` fix.